**The `PRICES` table in the orchestrator-pattern notebook**

`PRICES` is the rate table in the Claude Cookbook notebook "Orchestrator pattern: big models for planning, small models for execution", published July 2, 2026. It lists dollars per million tokens for the two models of its Managed Agents team, a Fable orchestrator and Sonnet workers. The Python code uses it only for an all-frontier cost counterfactual.

```python
PRICES = {
    "claude-fable-5-1": {"input": 10.0, "output": 50.0, "cache_read": 0.25},
    "claude-sonnet-5-5": {"input": 2.0, "output": 10.0, "cache_read": 0.20},
}
```